**`type` in Add Session Resource**

`type` is one of the two required body parameters of Add Session Resource, the beta Claude API endpoint at `POST /v1/sessions/{session_id}/resources`; the other is `file_id`. Its value is the literal string `"file"`, which states the kind of resource being added to the Managed Agents session. A body with both required fields looks like this:

```json
{
  "file_id": "file_011CNha8iCJcU1wXNR6q4V8w",
  "type": "file"
}
```